A rate used once on the fly is nobody's recorded number, and the next quote would lack it. So when an estimator says "use X an hour for this quote", the figure is neither applied to that run nor echoed. The reply explains that the rate is not on file and offers to record it properly, with a name and date, so that all later quotes are priced on it. That offer is the `onboarding` step 10 update, and Claude for Manufacturing makes it for any rate typed outside step 10, including during `quote-build`.